# How to take a web app change from editor to pull request with Claude Code

This sequence combines four Claude Code features for a developer who works in VS Code.

1. **Write the change in the editor.** The Claude Code extension for VS Code runs inside the editor, so you stay in one window. Read Claude's edits as inline diffs, and use the integrated terminal when you need one.

2. **Test it in a real browser.** The Chrome integration lets Claude control your browser with your logged-in sessions. Testing web apps is one of its intended uses, along with filling forms, so you can ask Claude to work through the page that you changed while signed in as you.

3. **Open the pull request and let it be reviewed.** With the Code Review integration in place, each pull request gets an automatic review. Its purpose is to catch bugs ahead of human review.

4. **Follow up after you leave your computer.** The Claude app, available for iOS and Android, can start Claude Code tasks and monitor them. From the app you can begin a cloud session for follow-up work. To reach the local session in VS Code instead, set up Remote Control, the feature that links the app to a session on your machine, with `claude remote-control` or `/remote-control`.

If the project later needs scripting or the Agent SDK, move that part to the CLI, since both are CLI-only. Local CLI and VS Code sessions read the same settings, `CLAUDE.md` and `.mcp.json` files.